**Pre-release checklist for a PHP integration with the Claude API**

Run through these items before shipping code built on the Claude API PHP SDK.

**1. The worst-case duration accounts for retries.** An attempt that times out is tried again, so a call can occupy a worker for the timeout × (`maxRetries` + 1), with backoff delays on top. Confirm that the surrounding job or request tolerates that total, and that `Anthropic\Core\Exceptions\APIConnectionException`, which is thrown at the end, is handled.

**2. Streaming calls with their own timeout use the right key.** In the `requestOptions:` of a `createStream()` call, `'transporter'` is ignored. The working form, with `GuzzleClient` standing for `GuzzleHttp\Client`, is:

```php
'streamingTransporter' => new GuzzleClient(['timeout' => 5.0, 'stream' => true])
```

Verify that `'stream' => true` is present. If it is missing, no data arrives before the response is complete, and the timeout constrains the entire stream.

**3. The workspace header isn't in the client's `extraHeaders`.** Search for `anthropic-workspace-id`. A value set through the client's `extraHeaders` gets replaced whenever the tool runner or a Managed Agents method runs, because those send their own `extraHeaders`. Use a middleware or a per-call `workspaceID:`.

**4. Loops over list results iterate items.** A page is what a list call returns, and `foreach` applied straight to it produces pages. Code that needs everything should look like this:

```php
foreach ($client->models->list()->pagingEachItem() as $model) {
    echo $model->id, "\n";
}
```

Where `getItems()` appears, check that the current page alone is what the author intended.

**5. Context-window checks read the right property.** `$client->models->retrieve($id)` returns one model, and its context window is `maxInputTokens`.